Validate Plugin Marketplace Archive (`POST /v1/organizations/plugin_marketplaces/validate_archive`) is the Plugins API endpoint that checks whether an uploaded `.zip` of a plugin marketplace would synchronize into claude.ai. It defines two error codes of its own: `unsupported_charset`, returned with HTTP 400, and `sandbox_egress_restricted`, returned with HTTP 403. These two are not its only failures, because it can also return the general HTTP errors that any method can. The Plugins API serves Claude Enterprise organizations only, and excludes Claude Platform (Claude Console) organizations and organizations with HIPAA readiness enabled.